A student asked for a syllabus, outline, graded essay, old exam or MBE set during setup has three options: paste it, give a file path, or reply "skip for now," which leaves a flagged gap in the practice profile to fill later. Questions requiring typed input get similar patience, with Claude announcing "This one needs a typed answer — I'll wait." and not advancing until a reply arrives. Both behaviors are prescribed by the cold-start-interview skill of the law-student plugin in anthropics/claude-for-legal.